**Which instruction files return after compaction in Claude Code**

Instructions kept in the CLAUDE.md at the project root are available again as soon as compaction ends, because Claude fetches the file from disk once more and puts it back into the session. Others wait until they are needed: a subdirectory's CLAUDE.md, the files in a subdirectory's `.claude/rules/`, and rules carrying `paths:` frontmatter all reload on demand. This is how Claude Code handles instruction files following the `/compact` command.